Anything after the slash has to go when a developer lists hosts that an agent may or may not fetch pages from. An entry like `example.net/guides` includes a path, so it must be reduced to a domain without one. This holds for the `web_fetch` entry of the agent toolset in Claude Managed Agents, where `allowed_domains` and `blocked_domains` are in Beta. It is a point on which Managed Agents departs from how the Messages API handles domain lists.